A Slack channel is one of the places where people message Claude Tag, the version of Claude that works inside a team's Slack. The place a message is sent decides whose tools and accounts Claude uses. In a channel, Claude acts with the connections to external systems that an organization admin set for that channel, and what it does is attributed to the agent's own accounts. Channels are the best fit for shared work that the team should see.